**Our report on Claude ticket routing has one column called "speed." Should that be minutes or hours? People keep arguing.**

They're probably describing two different metrics, so split the column.

Time-to-assignment runs from when a ticket is submitted until it's assigned. Best-in-class systems often average under 5 minutes, and many aim for near-instantaneous routing, which LLM implementations make possible. Faster assignment generally leads to quicker resolutions and happier customers.

Average handling time covers the whole ticket, from start to resolution. Many organizations try to keep it under 24 hours for non-critical issues, but benchmarks vary widely by industry and complexity. Efficient routing can cut this time significantly.